**Question:** I administer Claude Code for my company. Can we add our own note to the warning people see before installing a plugin? And I thought `strictKnownMarketplaces` could only match on hosts, so what about marketplaces stored in local folders?

**Answer:** Both were addressed in Claude Code 2.1.69 (March 5, 2026). The `pluginTrustMessage` option in managed settings appends organization-specific context to the plugin trust warning shown before installation; your text is added to that warning.

Host matching is also not the only pattern option. The release added `pathPattern` to `strictKnownMarketplaces`, which regex-matches marketplace sources that are files or directories. It works alongside `hostPattern` restrictions.